**Design note: compaction and tool changes for a long-running Claude Fable 5.2 agent**

*Context.* Claude Fable 5.2 has preserved thinking: the Claude API checks every replayed `thinking` block against the `system` prompt, `tools` and earlier messages. Our agent compacts in the background, keeps recent turns, and gains tools when connectors attach.

*Compaction.* We will measure on-demand compaction under the `compact-2026-09-04` beta, whose append-only form serves background and keep-tail compaction, after verifying that our model and platform support it. Server-side compaction takes our summarization prompt in `instructions`. The on-demand summarizer reads earlier thinking in all cases, whereas threshold compaction with custom `instructions` summarizes without it on models with preserved thinking.

*Summarizer model.* Threshold compaction always summarizes with the request's own model. On-demand requests can name another supported model, but we restrict the choice to models with preserved thinking. A single compaction request on any other model would invalidate kept turns' thinking produced before it.

*Tools.* Where the platform offers it, the `inline-tools-2026-09-15` beta handles newly learned tools, same-name tool changes and re-listing connectors in append-only fashion. We measure that scheme too.

*Client-side fallback.* Without on-demand compaction, we keep the tail ourselves and send every assistant turn older than the compaction boundary without thinking. Our store retains thinking, so we write a boundary marker, which makes the strip deterministic and the outgoing bytes stable across requests and restarts.

*Logging.* Each compaction is logged under that name, because it is the only boundary where a prefix change is legitimate.